Per-message effort depends on a decision that the application must supply: which user turns are hard. The feature, part of the Claude API, lets the effort level (how many tokens the model spends) change between turns while the cached prefix is kept. The decision can come from the task type, where the application already knows it, or from a classifier that labels turns. A classifier is not neutral in the measurement, because the time it takes and the errors it makes both count in the result.